Someone has to read a Model Context Protocol (MCP) Specification Enhancement Proposal (SEP) and ask for changes, stand beside the author when it is presented, carry it to the Core Maintainers for review, and check the Final artifacts. The same person updates the status through the workflow, manages the labels and tracks implementation. In the SEP process all of these duties belong to the sponsor, the Maintainer or Core Maintainer acting on the sponsoring group's behalf.